"Objects are landing, so everything is being delivered" is the wrong conclusion to draw while checking Enterprise Frontier Safeguards (EFS, beta) on Claude Models on Google Cloud (Anthropic managed). An EFS workspace points to your bucket for Transcripts and for Safety Cases, the cases that Anthropic sends for your team to review. Whether those two kinds of data arrive isn't something that the new objects can tell you. What your test requests produce in the bucket is a different category, called Sealed Safety Data.